**Is it true Fable cut CI time for Boris Cherny's team to about a third? How did it manage that?**

That matches what he reported. On the Ramp episode of Office Hours, Boris Cherny of Anthropic said the Fable model reduced his team's CI time from, "I think," an 18-minute P50 (median) to a 6-minute P50, so the figures are his recollection. He gave it as an example of a dynamic workflow, where Claude orchestrates subagents. The gains came from repeated profiling and one optimization after another. Once code landed, Fable used a routine to schedule itself to run a day later and collect real production data. It repeated that cycle for days until the wins had landed, then showed him a chart when it was done.